**Units on `usage.list_cost`? And is it what this session's work is worth at list price?**

Cents, and yes. A Claude Managed Agents session (beta) reports its cumulative consumption priced at public list rates, as a whole number of cents inside a string, next to a currency code:

```json
"list_cost": {
  "amount": "187",
  "currency": "USD"
}
```

That object means $1.87. Reading it as dollars overstates the cost a hundredfold. Since `amount` is a string, convert it before doing arithmetic, as in this Python line:

```python
dollars = int("187") / 100  # 1.87
```

The figure is cumulative, so it covers everything the session has consumed so far and not just the last turn.